Before adding anything new to her laptop, Mei, a freelance developer, likes to know what comes in the package and whether any part of it runs on her own machine. She is looking at E2e, a plugin in the Claude plugin marketplace for writing, running and debugging tests.

The "What's included" part of its listing names three items. The first is a component called E2e, marked "Runs on your computer," which answers her question about local execution. The second is create-verification-skill, which generates a project-local verify-<app> skill and feature map on top of e2e, the testing tool that the plugin installs. The third is named e2e in lowercase. It writes, migrates, runs and debugs end-to-end tests for web, mobile, desktop and Electron apps.

Mei should read the names carefully, because the capitalized E2e component and the lowercase e2e item are separate entries on the list.